**The Grasshopper Bank connector for Claude**

Grasshopper Bank is a connector listed in the Claude marketplace on claude.com, where its tagline reads "Query and analyze your financial data". Technically, it is an MCP server, the component that connects Claude to a user's banking data. Through that connection the user gets AI-powered access to account information, transactions and other insights.

The intended audience is narrow. The server is purpose-built for people who bank with Grasshopper Bank, and its role is to carry their banking data into the workflows they run in Claude. A customer working in Claude does not have to switch tools to bring that data into the task at hand.

Natural language is the interface. The Grasshopper Bank listing names four activities that a customer can carry out by asking Claude in ordinary words:

1. Querying balances.
2. Analyzing spending patterns.
3. Retrieving transaction history.
4. Surfacing financial trends.

Two of these activities look up existing information, namely balances and transaction history. The other two, spending patterns and financial trends, are analysis of the data. That split matches the two verbs in the tagline, "query" and "analyze", and both kinds of request are phrased the same way, as plain questions or instructions addressed to Claude.